Memory is a poor guide to what a Claude model supports, because the facts move from release to release. A developer may recall that a model takes `effort`, offers certain levels, or behaves a certain way with `thinking` or `effort` left out, or that a feature exists on Bedrock, Vertex or Foundry. Any of these recollections may be out of date. The safe practice is to read the answer fresh, from current Claude Platform documentation or from the live Models API.